**Briefing: from the earnings-season problem to Rogo's agents**

*Subject.* This briefing covers the Anthropic and Rogo webinar "Building Long-Running Agents for Finance with Rogo and Claude."

*The problem as the webinar frames it.* An analyst responsible for around 20 companies cannot be on every call during earnings season. Beyond the calls, the webinar's description says that much of the rest of the work is manual and repetitive. It points to coordination across several parties and to repeated entry of the same data.

*What Rogo did.* Rogo built agents for earnings season and for manual finance workflows, the same two areas that the problem statement raises. The webinar covers how Rogo built them, and that account includes lessons and pitfalls.

*The construction topics.* For teams that want to build a long-running, event-based agent, meaning one that runs in the background and wakes up when something happens, the session covers these elements:

- triggers
- keeping state across sessions
- tools and computer use
- where a person checks in

The last item means that human involvement is part of the build discussion, even though these agents are described as moving work forward without being prompted.

*Other ground covered.* The session also takes up what recent Claude models make possible. Its final listed topic is adoption: how to approach trust, security and rollout, and where to start.

*Speakers.* Strib Walker, Head of Product at Rogo, and Nathan Wu of Applied AI at Anthropic are the featured speakers.